Editorial staff spend significant time building and curating content at Thomson Reuters, and CTO Joel Hron saw tremendous potential to speed up that work using Anthropic's computer vision and tool use capabilities. Computer vision for editorial teams was one of two areas that Anthropic's case study listed as under exploration at Thomson Reuters when it was written; the other was agent frameworks for complex tax workflows.